Apps → Web and mobile apps → [Claude app] → Auto-provisioning is where an admin starts confirming a Google Workspace SSO/SCIM email mismatch in the Google Admin console. It shows which attribute is mapped to the email field sent to Claude. Next, in the same app's SAML attribute mapping section, the admin finds the attribute mapped to email and notes its source. Finally, Directory → Users → [User] lets the admin compare one person's Primary email with any listed Alias emails. These checks apply to Claude Enterprise plans and Console organizations using SCIM provisioning.